The output template for growth-pulse, a skill in Anthropic's Small Business plugin, fixes the order of the report's headings. It opens with "Growth pulse — <period>" and one sentence on what that period says about the growth engine. Four headed parts follow, and an appendix of data sources unavailable that run, if any, closes the page.

```
## Growth pulse — <period>
### The numbers
### What's working
### What isn't
### Do these three things
<Appendix: sources unavailable this run, if any.>
```